Hannah runs both a Model Context Protocol (MCP) client and an MCP server for a logistics firm. To follow a shipment lookup through her logs, she has been squeezing a tracking tag into an unrelated text field.

The `_meta` field is the proper place for it. MCP clients and servers use `_meta` to attach additional metadata to their interactions, and the 2026-07-28 schema calls its contents a `MetaObject`, typed as `Record<string, unknown>`. Hannah adds an entry with a key of her own:

```json
"com.example/trackingTag": "shipment-lookup"
```

Not every key is hers to use. MCP reserves certain key names for protocol-level metadata, and implementations MUST NOT make assumptions about the values found at those keys. Individual schema definitions may also reserve particular names for purpose-specific metadata, so she checks the definition of each message type before choosing a name.